**Q: After we present our MCP SEP, do the maintainers vote on the spot? And can it close early if enough say yes?**

A: No to both. Following the presentation of a Model Context Protocol Specification Enhancement Proposal (SEP), the sponsor opens a recorded vote lasting seven calendar days and links the record from the SEP's PR. The vote remains open for the full seven days.

There is also a deadline: voting must conclude before the soft freeze date, which is when the release cycle's review window ends. If a vote cannot finish before the window closes, it is deferred to the next window. A presentation very close to soft freeze may therefore leave too little time for the vote.